An upgrade, in preserved thinking, is a model switch whose new model reads the existing thinking blocks, leaving `input_transformations` as `[]`. Moves onto Claude Fable 5.2 or Claude Mythos 5.2 count as upgrades from Claude Opus 5.5, Claude Sonnet 5.5, Claude Haiku 5.5, Claude Fable 5.1, Claude Mythos 5.1, Claude Opus 5, Claude Fable 5, Claude Mythos 5, and earlier Opus, Sonnet and Haiku models. The two models also read one another's blocks. This holds on the Claude API and on every platform offering both models in the switch.